Three credentials can manage organization webhooks on Claude Platform: an Admin API key (`sk-ant-admin...`), an `org:admin` OAuth token bound to the Default Workspace, and an `org:admin` token with no workspace binding. A token tied to any other workspace still reaches beyond that workspace on other Admin API endpoints, since the binding does not confine it there. It fails to qualify for `/v1/organizations/webhooks`, though.